After his company's error tracker refused the agent's login, Stefan, a platform engineer, asks whether approving access again would help, or whether a company-issued token could be stored instead. In the Sentry triage quickstart for Claude Managed Agents (`anthropics/claude-quickstarts`), neither route works when the Sentry organization rejects the user-bound MCP OAuth token through SSO enforcement or a similar policy. The org-issued token that would work needs the header `Authorization: Sentry-Bearer`, but the vault that holds the agent's credential can only send `Bearer`. The quickstart's `CLAUDE.md` therefore tells Claude, "Do not loop on re-authorizing." Claude is instead to show the user the README's "Known limitations" and the `sentry-cli` alternative it points to. Stefan's next step is to read that part of the README.